**Question:** spiffe-helper wants a `jwt_audience`. For the Claude API, should that be something specific to my organization or workload?

**Answer:** No, it's a fixed value. When you fetch a JWT-SVID (SPIFFE's signed JWT identity) for Workload Identity Federation with the Claude API, the audience is always:

```text
https://api.anthropic.com
```

Use that string in each place where the audience appears:

- `jwt_audience` in spiffe-helper
- the SPIFFE Workload API `FetchJWTSVID` call
- the `audience` matcher of your federation rule at Anthropic

You have to name it yourself because the SPIFFE Workload API requires the caller to supply `aud` at fetch time. The workload-specific part of the token is `sub`, which holds the workload's SPIFFE ID.